**Wasn't there an iPhone option for Claude Code when the web version came out?**

There was. As part of the research preview of Claude Code on the web, announced on October 20, 2025, Anthropic made Claude Code available in its iOS app so that developers could explore coding with Claude on the go. Anthropic described the mobile version at that time as an early preview, and said it hoped to refine the mobile experience quickly based on user feedback.